# Technical Briefing: What Runs Inside Vibecode

**Subject.** Vibecode is an app builder used entirely from a phone. This briefing summarizes its use of Anthropic's tools as Anthropic's case study of the company reports it.

**Engine.** Claude Code is the complete engine behind Vibecode's app-building experience, and Vibecode runs it programmatically under the hood. Four kinds of work are handled there:

1. It generates production-ready front-end code in React Native/Expo.
2. It creates backends covering APIs, databases, and authentication.
3. It orchestrates code across multiple files in complex project architectures.
4. It runs tool-based workflows optimized for mobile interaction.

Users simply state what they want in plain language through a polished interface, and Claude converts the description into a working mobile application.

**Fit with requirements.** These duties match what the team was looking for when it selected a model: dependable, clean React Native output, the ability to manage complex backend systems, and multi-file orchestration, all consistent on mobile devices. Vibecode picked Claude for its code generation, multi-file reasoning, tool use, and agentic workflows.

**Integration effort.** The case study says that reliable code generation spared Vibecode from building extensive error-handling infrastructure. It describes the API integration as straightforward, with outputs predictable enough for a fast move from testing into production.

**AI inside users' apps.** Vibecode is also enabling users to create agentic apps, which are applications with AI capabilities built directly into them, and it uses the Claude Agent SDK for this. CEO Ansh Nanda said Vibecode believes vibe coders will push the boundary of what is possible, not just create simple applications.